Mei's team deploys through three MCP servers, one each for dev, staging, and production, and every server has a `release` tool. She wants a single check to run before Claude Code calls any of them.

A `PreToolUse` hook, a script that runs before a tool call, does this. She adds it to the project's `.claude/settings.json`:

```json
{
  "hooks": {
    "PreToolUse": [
      {
        "matcher": "^mcp__.*__release$",
        "hooks": [
          { "type": "command",
            "command": "${CLAUDE_PROJECT_DIR}/.claude/hooks/release-gate.sh",
            "args": [],
            "onFailure": "block" }
        ]
      }
    ]
  }
}
```

The matcher catches `release` on every server. Mei saves the gate script as `.claude/hooks/release-gate.sh` and makes it executable with `chmod +x`. With `onFailure` set to `block`, which needs Claude Code 2.1.295 or later, the release is blocked if the script can't start or times out. On Windows outside WSL, a bash gate script can't start, so every release is blocked.